**One company, two platforms, two routes to ZDR**

Picture a company that calls the Claude API directly for one product and uses Claude Platform on AWS for another. For the first it would reach Anthropic's sales team through claude.com/contact-sales, and for the second its Anthropic account representative, who is also the contact for Claude Models on Google Cloud (Anthropic managed). Claude in Microsoft Foundry has its own guidance, which covers where the arrangement is enabled. All of these routes lead to zero data retention, specifically Legacy ZDR.